A frontend developer is laying out columns of work cards and must decide whether they shrink on narrow screens or keep their width. The Canopy build plan, which describes a JIRA-like project management app in Anthropic's archived repository anthropics/riv2025-long-horizon-coding-agent-demo (`prompts/canopy/BUILD_PLAN.md`), makes that decision explicitly for its Kanban board.

Columns have a fixed width of 300px with a 16px gap between them, and they sit in a container that scrolls horizontally. Inside each column, the issue cards have their own scrollable container. The default columns are "To Do", "In Progress", "In Review" and "Done". Those four are only the defaults: the plan makes columns configurable per board, and a project can have multiple boards. The repository, built for the AWS re:Invent 2025 demo, is no longer maintained and is provided as-is for reference.